`$.prompt.read`, `$.session.messages`, `$.session.id`, and `$.agent.list` are mods API calls that a Claude Code mod test answers with `{ value }` stubs, hooks registered with `on` in place of Claude Code. Whatever sits under `value` is what the call resolves to in the mod, and `'...'` marks text to fill in.

```typescript
on('prompt.read', () => ({ value: { text: '...', cursor: 0 } }))
on('session.messages', () => ({ value: [{ role: 'assistant', text: '...', toolUses: [] }] }))
on('session.id', () => ({ value: 'abc123' }))
on('agent.list', () => ({ value: [] }))
```